**`CLAUDE_CODE_AUTO_MODE_SERVER=1` behind an LLM gateway**

Setting `CLAUDE_CODE_AUTO_MODE_SERVER=1` turns on the server-side check that Claude Code's auto mode uses. Claude Code 2.1.319 (November 6, 2026) changed this for sessions behind an LLM gateway: the value `1` took effect even when `CLAUDE_CODE_DISABLE_EXPERIMENTAL_BETAS` was set. One condition came with the change. If managed settings are what set `CLAUDE_CODE_DISABLE_EXPERIMENTAL_BETAS`, those managed settings must set `CLAUDE_CODE_AUTO_MODE_SERVER=1` too.